"I want my lead agent to hand work to the two helpers I wrote, or to a copy of itself, and to nobody else," says the developer of a smart-thermostat cloud service. She has already created a code reviewer and a test writer.

In Claude Managed Agents (beta), the lead's `multiagent` config controls who can receive delegated work. `predefined_agents` lists the allowed agents by ID, and setting `inline_agents` to `disabled` limits delegation to those listed agents. The pair of settings appears twice: under `subagents`, for agents that the lead spawns in their own threads, and under `workflows`, for runs that handle work with many pieces. With the Python SDK, she passes this argument to `client.beta.agents.create` for the lead:

```python
multiagent={"type": "multiagent_20261001",
            "subagents": {"type": "enabled", "predefined_agents": [reviewer.id, test_writer.id, {"type": "self"}],
                          "inline_agents": {"type": "disabled"}},
            "workflows": {"type": "enabled", "predefined_agents": [reviewer.id],
                          "inline_agents": {"type": "disabled"}}}
```

Here `reviewer` and `test_writer` are the agent objects she created earlier, and `{"type": "self"}` stands for a copy of the lead.